Losing zero data retention (ZDR) is the consequence for a customer whom a platform marked under only the ZDR terms and now moves to Enterprise Frontier Safeguards (EFS) on Claude Platform. Given that outcome, two things come before anything else. The platform completes its organization setup, with the EFS terms included, and it asks whether this customer can be marked for EFS. It takes no further step until it hears back with a confirmation from its Anthropic account team.